**Q: My assumption is that `/hookify:list` goes straight to searching for rule files as its very first action. Is that right?**

Not quite. Before any search, the `/hookify:list` command in the hookify plugin (from Anthropic's claude-plugins-official repository) tells Claude to load a skill named `hookify:writing-rules`. The instruction sits at the top of the command file:

```
**Load hookify:writing-rules skill first** to understand rule format.
```

The stated reason is to understand the format of hookify rules, which are markdown files with YAML frontmatter that define a pattern to watch for and a message to show. The numbered steps come after that: finding the rule files with the Glob tool, reading them and presenting the results. Skill is among the command's allowed tools, together with Glob and Read.